**Launch planning for three client apps**

An agency is scheduling releases for three clients, each with an OAuth app for Sign in with Claude, which is in beta. Publishing normally means proving a domain through a DNS record and sending the app to Anthropic for review, after which any Claude user can sign in.

*The first client* has its homepage at `https://www.example.com` and uses an authentication vendor whose servers host the redirect URI. An app's domain comes from its homepage, with any leading `www.` dropped, so the domain to prove is `example.com`. The vendor's domain needs no proof for publishing, since only the homepage's domain is checked at that point. The agency allows for up to 48 hours for the DNS change to take effect. This app also offers Linked billing, so the team tests and publishes it through the Linked billing process, while the Sign in with Claude rules for sign-in continue to hold.

*The second client* pays Anthropic by invoice. With invoiced billing, publishing makes the app live immediately, and later changes skip review. The agency leaves no gap between the publish date and the launch date, and it finishes testing before anyone publishes.

*The third client* has its organization's default workspace in the EU. The Claude Console can't send this app for review, and it can't send later changes either. Both go through [Anthropic support](https://support.claude.com/en/articles/9015913-how-to-get-support), so contacting support is the step on this client's schedule.